Support tickets for a podcast transcription service keep asking the same three things: how much has this app cost us this month, can we limit it, and how do we disconnect? The team has started sketching a settings screen for all three.

Customers who pay through Linked billing already have those controls. Linked billing is the beta Claude Platform OAuth feature that bills an app's Claude API requests to the customer's Claude organization, and the customer manages the connection on the Linked platforms page (https://platform.claude.com/keys/linked-platforms) in their Claude Console. A member with the Admin or Billing role can see there what the app has cost this month and can set a spend cap, a monthly US dollar limit for that app. To disconnect, the member clicks the app, clicks **Unlink**, and confirms in the dialog box. The support team can send those steps as its reply.